"Simple Yes/No Decision" is Pattern 1 in the interactive-commands reference of the plugin-dev plugin's command-development skill. It places a confirmation, asked through the AskUserQuestion tool, in front of a destructive operation in a Claude Code slash command, and the question states what will be deleted:

```markdown
Question: "This will delete all cached data. Are you sure?"
Header: "Confirm"
Options:
  - Yes (Proceed with deletion)
  - No (Cancel operation)
```

Selecting "Yes" runs the deletion and reports completion. Selecting "No" cancels the operation and exits without changes.